RunDeployment triggers a manual run of a scheduled deployment in Claude Managed Agents (beta). The run starts immediately, with no wait for the cron schedule, and it is marked with `trigger_context.type: "manual"`.

```
POST /v1/deployments/{deployment_id}/run
```

The endpoint works even while the deployment is paused. The matching method in the Python and TypeScript SDKs is `client.beta.deployments.run`.